**Q: Side effects and recalls: does the Arca plugin for Claude have anything on those?**

It does, under the heading of drug safety and pharmacovigilance. The marketplace listing for Arca Life Sciences, also titled Arca FDA, Trials & PubMed, names adverse events along with FAERS, VAERS and MAUDE, plus vaccine adverse events. For recalls it lists both drug recalls and device recalls, and it includes post-market surveillance as well. The access is read-only: you can search the public records Arca mirrors and follow citations to the originals, but the plugin cannot file a report, and it has no access to patient data. Its results are research material, not medical advice.